Claude Fable is Anthropic's most advanced generally available model, rated Very High in token intensity for Claude Enterprise consumption planning. It is best for the hardest, open-ended, highest-value work: deep research, complex analysis, and long-running agentic work. Claude Opus is rated High. It suits complex reasoning, research, writing, analysis, coding, and multi-step tasks, and it is a strong default for most roles.